**Q: I pasted a working Claude Haiku 4.5 request into my Claude Haiku 5.5 test script and it failed. It sets `top_k` and ends with a half-written assistant reply. Which part is wrong?**

Both parts need fixing. The half-written reply is an assistant message prefill, meaning you write the start of the model's answer yourself. Claude Haiku 5.5 returns an error for prefill, so the last item in the `messages` array has to be a user turn.

The `top_k` setting is one of three sampling parameters that can return an error on Claude Haiku 5.5. The other two are `temperature` and `top_p`. Remove all three from the Claude API request, including any that a helper function adds for you.